A developer might want edited files formatted automatically, commands checked or stopped before they run, an alert whenever Claude needs input, or extra context supplied when a session starts. In Claude Code, each of these jobs is a typical use for hooks, which are shell commands the user defines and Claude Code runs at key lifecycle points. The same mechanism covers project rule enforcement, automation of repetitive work, and connecting Claude Code to existing tooling.